**Field name format in Claude Code skill frontmatter**

Frontmatter field names in a Claude Code skill's `SKILL.md` are lowercase words separated by hyphens. `disable-model-invocation` and `allowed-tools` both follow this pattern. The single exception is `when_to_use`, which joins its words with underscores. Getting the separator right matters, because Claude Code ignores a field name it doesn't recognize and reports no error.

```yaml
---
disable-model-invocation: true
allowed-tools: Read Grep
---
```